**Moving a token's expiry from April to May 2026 in a vault**

An MCP OAuth credential in a Claude Managed Agents vault (beta) might be created with an expiry of `2026-04-15T00:00:00Z` and later updated to `2026-05-15T00:00:00Z`. Java code treats the two moments alike: it parses the timestamp into a `java.time.OffsetDateTime` before handing it to the Anthropic Java SDK. The parsed value goes to the builder method `expiresAt`, on `BetaManagedAgentsMcpOAuthCreateParams` at creation and on `BetaManagedAgentsMcpOAuthUpdateParams` at rotation.

```java
var firstExpiry = OffsetDateTime.parse("2026-04-15T00:00:00Z"); // create: .expiresAt(firstExpiry)
var nextExpiry = OffsetDateTime.parse("2026-05-15T00:00:00Z");  // update: .expiresAt(nextExpiry)
```